**Q: I'm new to the Common Room plugin. If I enroll a couple dozen named people in a sequence, can I read the AI-written messages before they go out?**

Yes, provided the destination uses RoomieAI prompts, meaning that Common Room's RoomieAI writes the messages. The contact-actions skill, part of the partner-built Common Room plugin in Anthropic's knowledge-work-plugins repository, tells Claude to offer that review first for named-contact enrollments. Claude is to fetch the drafts with `commonroom_get_message_drafts`, 10 contacts per call, and keep calling until every named contact is covered. With 25 named contacts, that takes three calls. The skill then has Claude apply whatever edits the seller makes to the drafts.